**Decision Guide: The Criteria Behind Kodif's Choice of Claude**

Kodif, a customer support automation company, evaluated multiple AI models and saw mixed results before it selected Claude in Amazon Bedrock. Its reasons, as reported in Anthropic's case study, can be arranged as four questions.

**1. Is the model accurate enough for sensitive actions?**
Kodif chose Claude for superior accuracy and for deployment flexibility in Amazon Bedrock. CEO Chyngyz Dzhumanazarov said: "Claude 3.5 Sonnet delivers the best accuracy, which is crucial for our highly sensitive use cases like refunds and cancellations."

**2. Is a custom-built system worth the effort?**
Early experiments at Kodif showed the limits of traditional machine learning. In one case, two PhD data scientists spent a month on a ticket classification system that Claude could match or exceed with minimal engineering effort. The case study does not say which Claude version that comparison involved.

**3. What does deployment demand, and what does the platform provide?**
Implementation in Amazon Bedrock required minimal engineering resources, and Dzhumanazarov called it "just as easy as hitting the API." The security and reliability of Claude in Amazon Bedrock proved essential for clients in industries where data protection is paramount. Bedrock's infrastructure also lets Kodif rapidly test and implement new Claude models as they are released.

**4. Does the model help with prompt work?**
Kodif's engineers particularly valued Claude's prompt improvement capabilities, which help optimize and refine prompts automatically. The engineering team noted that Claude can even recommend improvements to prompts.

These answers reflect one company's evaluation, and the accuracy judgment is Dzhumanazarov's statement about Claude 3.5 Sonnet.